**`permission_prompt` in `canUseTool` sessions**

The `permission_prompt` type of Claude Code's `Notification` hook has its own timing in sessions that send permission requests to the Agent SDK's `canUseTool` callback, which is how Claude Desktop and the VS Code extension host Claude Code. There it fires about six seconds after Claude asks for permission, and typing doesn't defer it. If you or a `PermissionRequest` hook answer sooner, it doesn't run. Setting `CLAUDE_CODE_DISABLE_PERMISSION_PROMPT_NOTIFY_HOOKS` to `1` turns it off in these sessions. Before v2.1.233, it didn't fire in them.